**Plugin option commands and organization-blocked plugins**

`claude plugin configure`, `claude plugin install --config` and `/plugin install` were all changed in Claude Code 2.1.337, released December 4, 2026. From that version, each of the three refused options for a plugin that the user's organization blocks. The same rule covered both `claude plugin` commands run from the shell and the `/plugin install` slash command:

```text
claude plugin configure
claude plugin install --config
/plugin install
```